Harder legal questions raised in Claude can be passed to an agent that draws up its own research plan, reads the sources and delivers an answer with citations. Claude displays the progress along the way and checks with the user ahead of any step requiring approval. That agent is Vincent, Clio's legal AI agent, reached through the Clio plugin.